`medium` is where Claude Opus 5.6, Claude Sonnet 5.6 and Claude Opus 5.5 start if a request says nothing about thinking depth, one step below the `high` default of Claude Opus 5. To get deeper or shallower reasoning from those three always-thinking models, a token budget is the wrong tool, as it returns a 400. The Claude API Java SDK exposes the right control as the effort parameter on `OutputConfig`.

```java
MessageCreateParams params = MessageCreateParams.builder()
    .model("claude-opus-5-6")
    .maxTokens(16000L)
    .outputConfig(OutputConfig.builder().effort(OutputConfig.Effort.HIGH).build())
    .addUserMessage("Review this algorithm for edge cases.")
    .build();
```